**Q: Is there a sensible Python pattern for call, retry and parse with Claude's structured outputs?**

Retry once on a cutoff, parse only finished replies, and send everything else to a person. This uses the Anthropic Python SDK; `TICKET_SCHEMA` is your JSON schema, and `send_worker` and `send_to_manager` are your own functions:

```python
import json
import anthropic

client = anthropic.Anthropic()

def ask_claude(message, max_tokens):
    return client.messages.create(
        model="claude-opus-5",
        max_tokens=max_tokens,
        messages=[{
            "role": "user",
            "content": f"Write a repair ticket for this message: {message}",
        }],
        output_config={
            "format": {"type": "json_schema", "schema": TICKET_SCHEMA}
        },
    )

def handle_message(message):
    response = ask_claude(message, max_tokens=4000)
    if response.stop_reason == "max_tokens":
        response = ask_claude(message, max_tokens=16000)

    if response.stop_reason == "end_turn":
        text = next(b.text for b in response.content if b.type == "text")
        send_worker(json.loads(text))
    else:
        send_to_manager(message)
```

The `stop_reason` field says why Claude stopped. A second cutoff, or any other reason, reaches the manager. This code doesn't handle API errors, such as a rate limit error, so handle those separately to keep any message from getting lost.